**Who to ask when a design system should reach everyone**

A designer with access to design systems in Claude Artifacts can build one, send it to named colleagues, and remove it later without help. Making it available to the entire organization, or making it the default, is different: neither a User, an Admin, nor someone in a custom role can do that. The same limit covers removing the default. On Team and Enterprise plans, these actions belong to an organization Owner or Primary Owner, who can also delete someone else's design system once it's shared with everyone.